Porting Claude API error handling between languages means renaming the spot where a failed request's ID is read from the SDK error. Capitalization is easy to get wrong: Java calls `requestId()`, TypeScript reads `requestID`, and Go and C# both read `RequestID`. Rust calls `request_id()`, while Ruby and Python use `request_id`. In PHP the accessor is `getRequestID()`. Each yields the identifier to include when contacting support.